The "Confirm Required Credentials" step of the Video SDK macOS runbook, in the partner-built Zoom plugin for Claude, lists three things a Zoom Video SDK app on macOS needs. The app credentials, an SDK Key and Secret, are stored server-side. The session token is a JWT (JSON Web Token) generated by the backend. Finally, the session fields `sessionName`, `userName` and role type are resolved before the app joins.